Printing both the reply text and the tool arguments live, from a streaming beta tool runner in Claude's TypeScript SDK, means reading two different fields of the same event type. Reply text is in `delta.text` and argument fragments are in `delta.partial_json`, both on `content_block_delta` events. Without `eager_input_streaming: true` on the tool, the API buffers each tool-input parameter and the fragments come in one burst at the end. The delta types to switch on are `text_delta` and `input_json_delta`.

```typescript
if (event.type === "content_block_delta") {
  switch (event.delta.type) {
    case "text_delta":
      process.stdout.write(event.delta.text);
      break;
    case "input_json_delta":
      process.stdout.write(event.delta.partial_json);
      break;
  }
}
```